**Q: Checking before I ship: in Zoom Video SDK, an ordinary participant can't shut the session down for everybody by calling `client.leave(true)`, right?**

Right. The Video SDK authorization reference in the partner-built Zoom plugin for Claude states that only a host or co-host can call `client.leave(true)` to end the session for all. When a participant calls `leave(true)`, only that participant leaves. Which group a user belongs to depends on the `role_type` claim in their JWT (JSON Web Token): a value of 1 gives host or co-host status, and a value of 0 gives participant status. Anyone who needs to end the session for everyone therefore needs a token with `role_type` 1.